**Q: Why does Claude seem to be missing most of my git history when it runs in GitHub Actions?**

Claude Code Action (`anthropics/claude-code-action`) uses shallow clones for performance, meaning it fetches only recent commits. For pull requests it uses `--depth=20`, the last 20 commits. For new branches it uses `--depth=1`, a single commit.

When a task needs the full history, configure that in the workflow's `actions/checkout` step, before Claude is called. The action's FAQ gives this example, which uses `actions/checkout@v6` with `depth: 0`:

```
- uses: actions/checkout@v6
  depth: 0 # will fetch full repo history
```